A bakery owner has been pulling her books into Claude for months and notices a warning label on the connection she uses. She wants to know how long it will keep working.

The connector in question is "[Retiring] Intuit QuickBooks" in the Claude marketplace, and its listing gives two dates. It will be removed from the directory on Dec 22, 2026. It will stop working in January 2027.

These are separate events. The December date concerns the connector's place in the directory, and the January date is when the connector itself ceases to function. The listing names the month of the shutdown without a specific day. It also tells users how to carry on: connecting "Intuit QuickBooks" keeps QuickBooks working in Claude.